For HIPAA, the status of the `/v1/agents`, `/v1/sessions` and `/v1/environments` endpoints on Claude Platform is "not eligible". These endpoints belong to Claude Managed Agents, the beta feature whose agents can be built in the Claude Console and run through the API. Every sub-feature of Managed Agents shares that HIPAA ineligibility.